Database settings such as `store.database_url` (the PostgreSQL connection string) and `store.pool_max_conns` (the pool's connection cap) apply on a self-hosted Claude Managed Agents server only after PostgreSQL is chosen as its data store. A server without that choice uses `memory`, and everything it keeps there is gone at the next restart. PostgreSQL is chosen by giving the value `postgres` to `store.backend`, also available as `CMA_STORE__BACKEND`.